**Can't upgrade `anthropic-java` this sprint but want to try a just-released Claude model. Stuck?**

*Our installed SDK predates the model, so `Model` has nothing for it.*

You can call it today by name. In the Anthropic Java SDK, `Model` accepts any string through its `of(String)` factory, and the request builder has a `String` overload that does the same thing:

```java
import com.anthropic.models.messages.MessageCreateParams;
import com.anthropic.models.messages.Model;

Model model = Model.of("some-new-model");

MessageCreateParams params = MessageCreateParams.builder()
    .model("some-new-model")
    .maxTokens(1024L)
    .addUserMessage("Hello, Claude")
    .build();
```

Replace `some-new-model` with the real model name. Passing the string to `.model(...)` equals passing `Model.of("some-new-model")`, so use whichever reads better. Both are intended mainly as a bridge until an SDK release includes the model; after you upgrade, switch to the typed constant.